The round-1 [GOAL] line in the math-proof plugin's siege skill is the ledger entry that sets what the run tries to settle, and the plan brief tells the judge sub-agent to write exactly one. When the problem fixes the claim, the goal is that claim in full, as posed, with all its parts. When the task is open-ended, such as improving, extending or strengthening a given work, or finding a significant result about something, the judge picks one precise statement: the most significant result it judges the attempt can establish. That choice is recorded as OPEN until it is settled.